A tabletop-game companion keeps track of each campaign's characters and plot threads between play nights. The developer is moving it to the studio's own agent server and wants to know which part of the setup keeps that saved knowledge in step.

On a self-hosted Claude Managed Agents server, the workers do it. Workers are the processes that you deploy to poll a `self_hosted` environment for work, and they sync memory stores. Prepare them the same way as for memory stores in self-hosted sandboxes.

The move involves one more task. A self-hosted server starts empty and can't import resources from the hosted service, so create the memory stores again on your server and update their IDs in your client.